Half price is what a job costs on the Claude Platform when it is submitted to run without needing an immediate answer. An e-commerce company that classifies its catalog overnight is Anthropic's illustration, and its advice is to move any work that can wait. The discount also combines with prompt caching, which stores content reused across requests. The feature is called batch processing.